The Model Selection Guide in the subagent templates reference of the claude-automation-recommender skill, part of Anthropic's claude-code-setup plugin, matches three model options to subagent work. Subagents are specialized Claude instances that run in parallel. The guide says haiku is best for simple, repetitive checks and is fast and cheap but less thorough. It calls sonnet balanced, best for most review and analysis tasks, and the recommended default. It reserves opus for complex migrations and architecture, describing it as thorough, slower and more expensive.